**Q: Doesn't sec-default make deny rules absolute for every plugin, including the ones our organization ships?**

No. Claude Code's sec-default mod checks a loosened `tool.check` verdict by running the dispatch a second time with only the user tier, the plugins a person installs, left out. An organization's plugin in the prepend or append tier, or a built-in plugin, takes part in both runs. If it allows over a deny rule, its answer stands. One side effect matters for plugin authors: a prepended plugin that loosens the verdict is what brings the second run about, so its hooks run twice on such a call.